Quarterly results call for a short, focused report, so writing at the length of a coverage initiation or rehashing company basics over several pages counts as a mistake. Two inputs beyond the press release still belong in it: what management said on the earnings call, and how the company performed relative to peers if similar companies have reported. This balance of brevity and context is described in best-practices.md, the guide within the earnings-analysis skill of the earnings-reviewer plugin in Anthropic's anthropics/financial-services repository.